**I searched Anthropic's Java SDK for a dedicated Bedrock client class and came up empty. My token is already exported in the shell. How do I wire this up?**

In Java, Bedrock is a backend that you plug into the regular client builder. Pass a `BedrockBackend` to `AnthropicOkHttpClient.builder().backend(...)`. When your bearer token is in the `AWS_BEARER_TOKEN_BEDROCK` environment variable, `BedrockBackend.fromEnv()` picks it up:

```java
import com.anthropic.bedrock.backends.BedrockBackend;
import com.anthropic.client.AnthropicClient;
import com.anthropic.client.okhttp.AnthropicOkHttpClient;

AnthropicClient client = AnthropicOkHttpClient.builder()
    .backend(BedrockBackend.fromEnv())
    .build();
```

A bearer token authenticates you to Amazon Bedrock in place of AWS credentials. Check that you exported it under exactly that variable name. After that, send requests with `client.messages().create(params)`.